**Just finished adding our Azure key in claude.ai as the Enterprise owner. From what point is our data under that key, and is there anything left for me to do?**

Coverage starts when the key is added. On Claude Enterprise, an Azure Key Vault key used as a customer-managed encryption key (CMEK) protects data written from then on. You know the add succeeded when **Encryption key configured.** appears, and you click **Done** to finish.

One follow-up task remains: tell your users which features changed. Adding the key turns off or changes some features for everyone in the organization, not only for admins. Keep in mind that the key is now permanent. It can't be removed or replaced, and if it's deleted, Anthropic can't recover the data it protects.